The Claude API handles a safeguard-flagged request to Claude Sonnet 5.6 or Sonnet 5.5 in a specific way when the customer hasn't configured fallbacks. The request doesn't move to another model. Instead, the model returns a 200 response that includes a stop reason. That remains the behavior until the API customer opts into fallbacks and configures them.